**I signed in to Google for Claude's calendar connector yesterday. Do I have to repeat that whole setup in every new chat?**

No, the connection is a one-time step. You connect Google Calendar once from your connector settings, and from then on Claude can use it in any conversation where the connector is turned on.

Turning it on is the part that happens inside a conversation. Select **+** at the lower left of the message box, look for **Google Calendar** under **Connectors** or **Plugins**, and switch it on. You can then ask about your schedule or have Claude add or change an event.